# Decision guide: block or allow, under the Anthropic Terraform provider's REVIEW.md

The review instructions in anthropics/terraform-provider-anthropic block breaking changes, measured against the base branch as if it were released. Just two kinds escape: an error moved from apply to plan, and a break that arrives with a state migration. These questions sort a pull request.

**Does it add a plan-time error for something that failed at apply?**
Allowing it requires that the apply fail for everyone, so a limit that differs by organization, platform or enabled feature is disqualified. The pull request must also demonstrate the failure on the base, either as the configuration with the API's error or as a test that pins it.

**Does it rename or reshape something and migrate state?**
Look for a checked-in test that runs the migration on state as the base writes it. Look too for a test or described Terraform runs in which that state reaches an empty plan once the configuration is updated and then destroys successfully. The pull request has to tell users what remains for them, for example a configuration edit or a `moved` block, in wording usable in the release notes.

**Does it go beyond the migration?**
Only the migrated type or attribute and the accompanying configuration edit are covered. Block narrowed validation, a forced replacement or a different request at apply, since a migration helps with none of them.

**Is a condition asserted but not shown?**
Treat the change as a break like any other. The same holds for an unmet condition and for any part that exceeds its case.

**Does it store a credential?**
File a blocking finding at Important severity unless the pull request explains why the attribute cannot be write-only. Cite the Secrets section rather than a break class; no case in the `tools/tfcompat` compatibility checker is needed.